**What does a user's message look like when it comes through a Managed Agents thread stream?**

On the Claude API's beta Stream Session Thread Events endpoint (`GET /v1/sessions/{session_id}/threads/{thread_id}/stream`), it arrives as a `user.message` event. Here is an example:

```json
{
  "id": "sevt_011CZkZGPp1iBcp4kaQSihUm",
  "content": [
    {
      "text": "Where is my order #1234?",
      "type": "text"
    }
  ],
  "type": "user.message",
  "processed_at": "2026-03-15T10:00:00Z"
}
```

This example has four top-level fields. The `id` begins with `sevt_`, `type` identifies the event as `user.message`, and `processed_at` is a timestamp. The `content` field is an array of blocks rather than a plain string, so the user's words sit in the `text` field of a block whose own `type` is `text`.